**Q: A colleague told me that Claude's data plugin steers away from red-versus-green charts and prefers blue and orange. Is that true, and what's the reason?**

Your colleague is right. Among the color principles of the data-visualization skill in Anthropic's Data Analyst plugin (GitHub repository anthropics/knowledge-work-plugins) is "Avoid red/green only". The reason the skill gives is that 8% of men are red-green colorblind, and it recommends blue/orange as the primary color pair. The warning is about relying only on red and green. The skill's accessibility guidance goes further and says never to rely on color alone to distinguish data series, but to add pattern fills, different line styles or direct labels.